**Can our shared client wrapper send `compact-2026-09-04` for both services?**

*One service asks the Claude API for summaries explicitly. The other relies on a token trigger. I'd like a single config constant.*

A single constant won't cover both, because each kind of compaction has its own beta header. `compact-2026-09-04` belongs to compaction on demand, the kind your first service uses, where the application requests a summary with the top-level `compaction` parameter. Your second service uses compaction at a token threshold, where the API summarizes older turns once input tokens reach the trigger. That kind has a separate header and its own API support details, so look them up for threshold compaction specifically. Check supported platforms separately for each kind too. Both features are in beta.